Terraform state for organization resources managed with the Anthropic Terraform provider (in beta) records several kinds of information. It holds the layout of your workspaces and service accounts, your federation issuers and rules, and the identifiers of your encryption keys. For OpenTelemetry destinations, it holds the endpoint URLs and the header names. State is Terraform's stored record of the configuration, and it is kept in plain text.